**Questions about token counts in the beta Messages API**

*Why do the numbers in `usage` matter?* Anthropic's API bills and applies rate limits by token count.

*How many input tokens did a request use in total?* Add `input_tokens`, `cache_creation_input_tokens` and `cache_read_input_tokens`. With values of 200, 1,000 and 8,000, the total is 9,200.

*Why is `output_tokens` above zero for an empty string response?* Requests are transformed into a format for the model, and the output is parsed before it becomes a response. The counts therefore do not map one-to-one onto the visible content.

*Do resent thinking blocks count as input?* Blocks removed by a binding check do not count toward `usage.input_tokens`. With the header `anthropic-beta: thinking-binding-controls-2026-08-01`, `input_transformations` reports them as `thinking_dropped`. Blocks that failed a check but stayed in the prompt, reported as `thinking_mismatch_allowed`, do count.

*Which entry in `usage.iterations` gives the context window size?* The last `message` entry does. A `compaction` entry never does, even when it ends the list. It records the tokens of the server-side request that summarizes the closing context, which may be a few thousand for a context of ~200k tokens. Its tokens are left out of the top-level `usage` fields.

*What does a `compaction` entry reveal about the closed context?* When an input-token trigger is in effect, which is the default at 150,000 tokens unless configured otherwise, the closed context had reached at least that threshold. The final iteration's output and tool results can push it higher.